Inside a spreadsheet assistant lives a hand-written function that guesses how hard each formula question is and assigns a number of tokens for reasoning. It was written for an earlier Claude model, and the developer wonders what becomes of it on Claude Haiku 5.5.

That function belongs to extended thinking, the manual mode on earlier models in which the developer sets `budget_tokens`. Claude Haiku 5.5 supports adaptive thinking, in which the model itself decides how much to think. Adaptive thinking is on by default for this model.

The developer's control is the effort parameter, which steers thinking depth. When a request to `claude-haiku-5-5` on the Claude API leaves `effort` unset, the default is `medium`. The difficulty-guessing function can go, with `effort` changed only where the assistant's answers call for a different depth.